Tracking attendance in a Zoom meeting means knowing who arrived, when, and when they departed. An arrival is reported with `participant.user_id`, `participant.user_name` and `participant.join_time`, the key fields of the webhook event `meeting.participant_joined`. A departure is reported with `participant.user_id` and `participant.leave_time`, the key fields of `meeting.participant_left`. Both events carry `participant.user_id`, which the sample code in the partner-built Zoom plugin for Claude uses to match a departure to a stored participant. The field lists come from that plugin's meeting event reference.

```javascript
const p = meeting.participants.find(
  p => p.user_id === payload.object.participant.user_id
);
```